**Q: Which document and text formats does Claude read?**

Anthropic's Claude product overview page lists eight kinds of file under documents and text that Claude can understand:

- Word documents (.docx, .doc)
- PDF files (.pdf)
- Plain text (.txt)
- Markdown (.md)
- HTML (.html)
- JSON (.json)
- CSV (.csv)
- TSV (.tsv)

Word appears with two extensions, so both .docx and .doc files are covered. The same group also takes in the structured text formats JSON, CSV and TSV, which Anthropic files alongside documents rather than under spreadsheets. Excel and PowerPoint files, images, notebooks and code files are listed on that page as separate categories.